Posting a text message, sending a fax and uploading a file for faxing each have a Zoom Phone API, named "Post SMS message", "Send fax" and "Upload fax file". A developer choosing permissions for these calls can check the Zoom plugin, a Claude plugin for planning, building and debugging Zoom integrations in the anthropics/knowledge-work-plugins repository. Its classic scopes reference associates all three APIs with the Zoom classic OAuth scope `phone:write`.